**When labels in a screenshot are too tiny to read**

A full viewport capture can shrink a table's fine text or a small toggle past the point of legibility. Claude's browser use tool solves this with a cropped, upscaled image of just the area in question, described by four values in viewport pixels and ordered `[x0, y0, x1, y1]`. Those values form the `region` input of `zoom`, the member of `browser_toolset_20260801` that complements `screenshot` and, like it, returns an `image` block.